To separate paying students from internal testing, the developer of a guitar-practice app plans a single shared label, "students," for the first message of each lesson. The goal is that one student's misuse shouldn't bring a restriction on the company's whole Claude API organization.

The plan falls short twice, and user profiles show why. A user profile lets Anthropic tell one end customer's traffic apart from the company's own usage and from other end customers' traffic, where an end customer is someone who uses Claude through the product. Attribution takes two actions. First, create one user profile for each student, since a shared one wouldn't distinguish them. Second, send that profile's ID, which Anthropic assigns, on every request made for that student. That includes follow-up questions and practice-plan generation as well as the opening message.